Rafael runs identity services for a call center. Two hundred agents behind one office network address will log in to a new knowledge-base connection on Monday, and his login service accepts only approved application names and caps new registrations per hour.

Both limits matter for a plugin's remote MCP (Model Context Protocol) server in Claude Desktop on 3P when users sign in outside **Code**. An authorization server that restricts client names must allow this pattern:

```
Claude Code (plugin:<plugin-name>:<server-name>)
```

The plugin name comes from `plugin.json` and the server name from `.mcp.json`.

Registrations add up as well. Each user's first sign-in on a device registers a client, and signing in again after **Disconnect** registers another. Rafael should check his registration limits, such as the hourly limit per network address, against Monday's expected sign-ins.